`data/data.db` is the test SQLite database in the Claude Cookbook guide "Text to SQL with Claude", published September 23, 2024. It has two tables. `departments` holds id, name and location, while `employees` holds id, name, age, department_id, salary and hire_date. The column `employees.department_id` is a foreign key that references `departments(id)`.

```sql
CREATE TABLE IF NOT EXISTS departments (
    id INTEGER PRIMARY KEY,
    name TEXT NOT NULL,
    location TEXT
);
CREATE TABLE IF NOT EXISTS employees (
    id INTEGER PRIMARY KEY,
    name TEXT NOT NULL,
    age INTEGER,
    department_id INTEGER,
    salary REAL,
    hire_date DATE,
    FOREIGN KEY (department_id) REFERENCES departments (id)
);
```